**`stream_events` as a buffer during a reconnect (Claude Managed Agents beta, Ruby)**

`stream_events(session.id)` does useful work before anyone iterates it. When a Ruby client rejoins a session mid-run, this call comes first, and new events buffer on the open stream while the history is being fetched with `list`. Only once the listing is complete does `stream.each` start tailing, meaning reading live events as they come.

```ruby
require "set"

stream = client.beta.sessions.events.stream_events(session.id)

# Stream is open and buffering
seen_event_ids = Set.new
client.beta.sessions.events.list(session.id).auto_paging_each { |past| seen_event_ids << past.id }

stream.each do |event|
  next if seen_event_ids.include?(event.id)
  seen_event_ids << event.id
  puts event.type
end
```